At a medical billing company, an IT lead named Tobias found that the HIPAA configuration now covered Claude Code and Cowork in local mode. Nobody on his team remembered switching it on, and he had started messaging each administrator to ask.

He can get the answer from the Compliance API instead. The activity feed at `GET /v1/compliance/activities` records `org_hipaa_claude_code_cowork_restrictions_enabled` when the HIPAA configuration is applied to Claude Code (local mode) and Cowork (local mode) for an organization.

```
GET /v1/compliance/activities?activity_types[]=org_hipaa_claude_code_cowork_restrictions_enabled
```

The activity's `reason` field explains the origin of the change. It reads `"admin_opt_in"` if one of the organization's administrators applied the configuration and `"enabled_by_anthropic"` if Anthropic applied it for the organization. A third possible value is `"unspecified"`, so any script Tobias writes should handle all three.